**Why a connector's MCP Apps are absent from both the Artifacts page and the sidebar**

When a user finds none of a connector's MCP Apps on the Artifacts page in Claude, and none in the sidebar either, the way the connector was installed may be the cause. Claude hides these apps in both places, even pinned ones, if the user got the connector from a Community listing. Only Verified directory connectors and custom connectors support global entry points, which are the marks on tools that make an app openable from the Artifacts page.